**Q: What exactly can `delete:compliance_user_data` wipe out on Claude Enterprise? Any gotchas?**

An Enterprise Admin API key with that scope can delete five kinds of content through the Compliance API: chats, files, projects, project documents, and code artifacts (Claude Docs documents are one example).

The main gotcha is what a chat deletion takes with it. The chat's other artifacts are deleted along with it, but its code artifacts stay. If you want those gone too, delete them separately, which the same scope permits.

Also note that the scope works only while the Compliance API is on, and that it doesn't cover read endpoints. A script that looks up chats before deleting them needs `read:compliance_user_data` as well.